The context document from The 4D Framework lesson is used again in the ethics lesson of AI Fluency for K-12 Educators, a Claude Academy course. After educators name one or two ethical tensions and turn them into commitments, they add those commitments to it. The additions cover the decisions they will not delegate to AI, when AI is useful in their practice, and what they will do when unsure whether a use is ethical.